Moving a deployment of the anthropics/commerce-agents shopping or merchant agent from a Claude 5.5 model to an earlier model switches on two things that were off: the grounding gates and the merchant's staging reminder. The move also changes where context for each request is placed. An earlier model receives it as a second system block, whereas a 5.5 model finds it in a system message that stays in the stored conversation. The repository's deployment guide calls this item per-request context.